**Ready to write the grader, but the owner has one objection**

The inputs for a Claude app's eval are drafted, and the owner replies that they are fine except that long documents are absent. Grading work waits. Long-document cases are added, the owner looks at the set once more, and only a clear yes releases the next step. An owner who never approved the cases has no basis for believing the score and will disregard it even though the eval runs. The required step is the input sign-off.